**Planning permissions before the reviewers start**

A trivia-night app is onboarding two staff members to look over safety cases from its Claude-powered question host. The developer assumes that the Terraform file that built the Google Cloud bucket also let staff in.

It didn't. With Enterprise Frontier Safeguards (EFS, in beta), Anthropic Human Review is off and reviewing Safety Cases is your own team's job, yet the setup file gives your team no access to review or respond. Grant that yourself in Google Cloud IAM. Reviewers need to list and read files in these Cloud Storage folders, inside the folder named after your Anthropic organization ID:

- `transcripts/`
- `review-cases/`
- `review-summaries/`
- `review-notices/`
- `review-responses/`

Limit read access to those five. Staff who respond to cases also need to create files, and that access should be limited to `review-responses/`.